# Decision guide: which control to use around Claude Code edits

Teams that build with Claude Code can enforce a policy at several points. A hook is a command that Claude Code runs on each matching action, and a required check is a job that branch protection demands on a pull request.

**You want Claude to hear about a violation right after it edits a file.** Choose a `PostToolUse` hook with the matcher `Edit|Write`. It runs too late to undo the edit, so have its script print the problem to stderr and finish with exit code 2. Claude gets the message and can repair the line. Keep the hook fast and limited to the changed file.

**You need coverage however the file was changed.** Add a pull request check as well. Rewrites made by a shell command do not trigger an `Edit|Write` hook, so the policy script should also run on every pull request. Claude Academy's API example uses this workflow and makes `check-endpoints` required in branch protection:

```yaml
name: API policy
on: pull_request
jobs:
  check-endpoints:
    runs-on: ubuntu-latest
    steps:
      - uses: actions/checkout@v4
      - run: scripts/check-endpoints.sh claims-api/routes/*.py
```

**The check is heavy, such as the full test suite.** Run it at the commit or the pull request instead of in a build-phase hook.

**A person has to approve the action.** Place that hook among the deployment gates, which Claude Academy's AI-native SDLC playbook calls Stage 5: Deploy. During the build, a prompt for approval puts a human back on the critical path of all the sessions running in parallel.